Storage in cloud infrastructure under the customer's own control is where data will be kept under a security offering that Anthropic announced on September 1, 2026. Anthropic's wording to eligible customers was that, once ready, the offering "will store data in cloud infrastructure you control." The name of the offering is Enterprise Frontier Safeguards, or EFS.